**Writing a Dockerfile for a service that talks to Claude. Which Python version should the base image have, and is bumping our old 0.x `anthropic` dependency a drop-in change?**

Pick an image with Python 3.10 or later, since that is the minimum for the Anthropic Python SDK. The install step is one line:

```bash
pip install anthropic
```

Don't treat the upgrade as drop-in. Moving off a 0.x release involves breaking changes, and the v1 migration guide lists them at https://github.com/anthropics/anthropic-sdk-python/blob/main/MIGRATION.md. Compare your existing code against that list before you rebuild the image with the newer package.